# Design note: why MCP tasks have one method for reading and another for writing

SEP-2663, the Model Context Protocol (MCP) Tasks Extension proposal created on 2026-04-27, lets a server answer `tools/call` with an asynchronous task handle that the client polls for the eventual result. The proposal has Final status and is preserved as a historical record, so the current MCP specification governs wherever the two differ.

**Decision.** Observing a task and changing it are separate methods. `tasks/get` is a pure, idempotent read, which means that any layer can cache it or replay it safely. Write semantics belong to `tasks/update` alone, and so does the eventual-consistency window of those writes.

**Rejected alternative.** In earlier drafts, `tasks/get` could carry `inputResponses`, the client's answers to requests that the server made during the task. One round trip would then have submitted answers and shown the resulting state. Three costs ruled this out:

1. A retried `tasks/get` could submit the same responses again, so the read was no longer idempotent.
2. The read path would have been bound to the eventual-consistency model of the write.
3. Intermediaries that cache or deduplicate reads would have had a more complicated job.

**Consequence for the response shape.** `tasks/update` replies with a bare acknowledgment and embeds no `Task` object. Everything such an object could tell the client is available from a follow-up `tasks/get`, and embedding it would bring back the non-idempotency that the split removes.

**Accepted cost.** Each round of input takes one additional round trip: the client writes with `tasks/update` and then reads with `tasks/get`. A task that never needs a request to the client never pays it.